An event planner named Gwen had months of older Claude tasks that ran on her desktop machine: vendor comparisons, seating charts, run-of-show drafts. She wanted a backup of the lot and was dreading the idea of opening each one in turn.

Claude Desktop may offer a single action for this. Where chat and Cowork are combined, new Cowork tasks run in the cloud, while earlier ones that ran on the computer stay there. If the Claude Desktop home shows a card about those tasks, selecting **Export Cowork data** keeps a copy of everything.

The option depends on that card being displayed, so Gwen should open the app and check the home screen first. For the transcript of one particular task that stayed on her computer, she can type `/export` inside that task.